**Time and cost for the Claude agentic search benchmark notebook? Need a rough figure before I ask for budget.**

It depends on whether you run the demo or a whole benchmark. In the Claude Cookbook agentic search notebook published on June 25, 2026 (Python, Messages API, testing `claude-sonnet-5-5`), the live cells run 3 demo questions, which takes roughly 5–10 minutes and a few dollars of API spend. Reproducing a full 900-question benchmark, the size of DeepSearchQA, takes a few hundred dollars and a couple of hours at moderate concurrency. The notebook itself does not re-execute the full run, so stepping through its cells only incurs the smaller cost. The three demo questions were written for the notebook to keep it fast and cheap and are not drawn from DeepSearchQA.